**Event order for a streamed web search call?** Claude API, streaming on.

Server-tool events are part of the normal server-sent events (SSE) flow. For a server tool that Claude calls directly, expect two patterns:

1. The `server_tool_use` block, which records the call, streams like a client `tool_use` block: one `content_block_start` event followed by `input_json_delta` events.
2. The result block (`web_search_tool_result` for web search) arrives complete in a single `content_block_start` event, with no deltas.

Read the result from its start event instead of accumulating fragments. Some individual tools have tool-specific event names that differ, so check each tool you enable.